A program that already holds a file opened in binary mode can send that object straight to Claude Platform's file storage, then read back the assigned ID and the byte count:

```python
with open("invoice.pdf", "rb") as f:
    uploaded = client.files.upload(file=f)
print(f"File ID: {uploaded.id}")
print(f"Size: {uploaded.size_bytes} bytes")
```

Two other forms work as well: any `PathLike` such as a `pathlib.Path`, and a tuple of filename, content and content type like `("report.pdf", open("report.pdf", "rb"), "application/pdf")`. All three go in the `file` argument of `client.files.upload()`, the Files API method in Anthropic Python SDK 0.124.0 or later, used with no beta header.